**Q: I've built plenty of banker decks, and I'm curious whether the Pitch Agent lays out a market-size slide differently from, say, a competitor slide. Does its guidance distinguish between them?**

It does. The pitch-deck skill in the Pitch Agent plugin (Anthropic's anthropics/financial-services repository) gives a typical structure for four content types in `formatting-standards.md`. Market definition slides use label boxes with bullet content plus commentary sections. TAM/sizing slides, the market-size kind, combine metrics callouts, data tables and key takeaways. Competitive analysis uses comparison tables or matrices, and financial summaries use charts with supporting data tables. These structures are described as typical, and the specific layout should still follow the template provided for the deck.